A warehouse assistant starts each chat able to look up stock. Once a supervisor signs in, it should also be able to reorder items. The developer currently rebuilds the `tools` array at that moment, which is costly: on the Claude API, modifying tool definitions invalidates the entire prompt cache, covering tools, system prompt and messages.

On a model that supports mid-conversation system messages, the reorder tool can arrive later in the conversation. The app leaves `tools` as first sent, appends a `{"role": "system"}` message, and places the tool's definition in a `tool_addition` block inside it. The same block serves for changing the definition of an existing tool.

This is a beta capability. The request needs the `inline-tools-2026-09-15` beta header and must run on a platform that accepts that header. Some cases still produce a cache miss, and Claude Sonnet 5 has no mid-conversation system messages.